Before boarding a flight, Hana wants to hand off a tidy job: rename an outdated helper across her open-source library, which lives on GitHub, and update the tests. The job needs nothing from the conversation she has been having in her terminal, and she only wants to look at the result after she lands.

A Claude Code cloud session fits. Cloud sessions run a task in a fresh cloud sandbox, cloned from GitHub, and they are meant for delegating self-contained asynchronous work that you check on later.

The other remote options match her goal less well. Remote Control is for steering a local session in progress from claude.ai or the Claude mobile app. Channels, a research preview feature, push outside events into a local session and deliver only while that session stays open. Because the sandbox starts from a GitHub clone, Hana describes the whole task when she delegates it.